Nadia's usual brief is one line, "make some launch graphics," and she then can't tell which words are signed off and which are new. For Claude Design, which lays out designs beside a chat with Claude, a fuller request makes the result checkable. It names each artboard (layout), points to the approved wording, and asks for citations and assumptions:

```text
Lay out the launch graphics as one design that follows our brand guidelines, with two artboards: a LinkedIn square and a US Letter one-pager.

Use the quote and numbers marked approved in q2-customer-story.docx and the product line from approved-lines.md word for word. Cite the paragraph or line each came from.

List your assumptions, including any wording that is yours. Where an artboard needs something those files don't have, say so on the artboard and leave the space empty.
```

Nadia swaps in her own formats and file names.